**Step 1 of `tres-request-skill-update`: Identify Submitter**

Step 1 of `tres-request-skill-update`, the feedback skill in the TRES Finance plugin for Claude Code, is titled Identify Submitter. It tells Claude to call `get_viewer`, a TRES MCP tool, with no arguments, and to extract the organization name from the response. Should `get_viewer` fail, Claude is to use `"Unknown org"` as the submitter and continue with the flow rather than stop.